**Pre-merge checklist: setup and teardown of a TypeScript browser toolset**

Use this list for a driver, the class that operates a browser for Claude's browser use tool, written with the beta browser toolset in Anthropic's TypeScript SDK. `Backend` stands for your own browser automation wrapper.

☐ **Import paths are right.** `@anthropic-ai/sdk/helpers/beta/toolsets` provides `BetaAbstractBrowserToolset20260801`, `ToolError`, and the types `BetaBrowserToolsetOptions`, `BetaToolsetCallContext`, `BetaURLContext`, `BetaBrowserNavigateResult`, and `BetaScreenshotResult`. `@anthropic-ai/sdk/resources/beta` provides `BetaBrowserNavigateInput`, `BetaBrowserScreenshotInput`, and `BetaBrowserLeftClickInput`.

☐ **The constructor supplies `browserState`.** This required report lists every open tab and what changed since the previous report. Because the class provides it, the class's own options type can omit it.

☐ **`close` awaits the parent first.** That order ensures no call is still using the browser. The backend then closes only if it is still open.

```typescript
class MyBrowser extends BetaAbstractBrowserToolset20260801 {
  constructor(
    private backend: Backend,
    options: Omit<BetaBrowserToolsetOptions, "browserState"> = {}
  ) {
    super({
      ...options,
      browserState: () => ({
        tabs: backend.tabs().map((tab) => ({
          tab_id: tab.id,
          title: tab.title,
          url: tab.url,
          active: tab.id === backend.active
        })),
        state_changes: backend.drainChanges()
      })
    });
  }

  // navigate, screenshot, and left_click go here

  override async close(): Promise<void> {
    await super.close();
    if (!this.backend.closed) {
      await this.backend.close();
    }
  }
}
```

☐ **The run closes the browser in `finally`.** The tool runner drives the agentic loop, and `runToolsEagerly: true` allows a call to begin while the response is still arriving. `urlPolicy` is your function that screens `navigate` URLs; without it, the SDK checks no URL.

```typescript
const browser = new MyBrowser(backend, { urlPolicy });
try {
  const runner = client.beta.messages.toolRunner({
    model: "claude-opus-5-6",
    max_tokens: 1024,
    tools: [browser],
    messages: [{ role: "user", content: "Open iana.org and report its title." }],
    stream: true,
    runToolsEagerly: true
  });
  for await (const stream of runner) {
    console.log(await stream.finalMessage());
  }
} finally {
  await browser.close();
}
```